A contractor is told that his client's meetings run on zoomgov.com, that the audio and video libraries should load from a path the team picks, and that the interface needs some tweaks. Each request maps to one customization option of `client.init()` in Zoom Meeting SDK Web Component View. The string `webEndpoint` is set to `'www.zoomgov.com'` for ZFG. Another string, `assetPath`, gives a custom path for the AV libraries. The `customize` object holds UI customization options, such as the meeting information shown or extra toolbar buttons.

```javascript
await client.init({
  zoomAppRoot: meetingSDKElement,
  webEndpoint: 'www.zoomgov.com',
  customize: { meetingInfo: ['topic', 'host'] },
});
```

He adds `assetPath` to the same object with the team's path as its value. None of the three is required; only `zoomAppRoot` is.